**Does `eager_input_streaming` guarantee piece-by-piece delivery for every kind of tool in the Claude API?**

No, strict tools are the exception. Fine-grained tool streaming normally forwards each fragment of a tool's input the moment Claude writes it. A strict tool's input, however, can arrive in larger parts, or all at once at the end of the call, even when `eager_input_streaming` is `true`. Don't build anything that depends on a steady flow of fragments from such a tool.

A second hazard comes with it: the call's block can stay open with its input cut short. Run the tool only when the stop reason is `tool_use`, and don't send an open block back in your next request.